Oluwaseun, a hydrologist, asked Claude to analyze river flow records and got a striking trend. His co-author, a statistician, won't sign off on a number until she knows how it was computed, and pasted screenshots haven't satisfied her.

The analysis was done with Claude Science, the beta feature that adds scientific research tools to Claude on Pro, Max, Ultra, Team and Enterprise plans. It gives Oluwaseun two ways to check how a result was made. He can see the code that produced it, or he can download the analysis as a Jupyter notebook to explore in his own tools.

Claude Science also supports working with a team: Oluwaseun can share an analysis, and he and his co-author can write up results together. One limit applies in the new version of projects (beta), where Claude Science doesn't work in shared projects yet.